**Q: Does `acme/*` count as every repo in the org against Claude Tag Bundle limits? Also, I got `repository_limit_exceeded` though the lists I read look under the limits.**

An `owner/*` entry such as `acme/*` counts once toward the limit of 1,000 distinct entries per list in the Claude Tag API (beta, Claude Enterprise only).

Your error may come from access you can't see. The other limits also count access that a repository read leaves out, such as access to a personal account's repositories or to a disconnected GitHub organization. Those limits are 32 GitHub organizations and personal accounts, plus 5,000 individually named write-access repositories and 5,000 read-only repositories per organization or account. Unlisted access is generally changed in claude.ai.